A sales trainer wants to invite the reps who actually use the call-prep skill to demo it for new hires. The report she receives gives a head count and nothing about who they are.

The Claude API's Get Skill Usage endpoint includes `user_id` only when the request grouped by `user_id`. Her administrator, on a Claude Enterprise plan with an API key that has the `read:analytics` scope, adds the grouping:

```bash
curl -g "https://api.anthropic.com/v1/organizations/analytics/skills?date=2026-09-14&group_by[]=user_id" \
    -H 'anthropic-version: 2026-10-21' \
    -H "Authorization: Bearer $ANTHROPIC_API_KEY"
```

Usage is now broken out per member, and each row's `user_id` is a tagged user identifier such as `user_...`. The same tagged value works in `filter[]=user_id:{id}` for looking at one rep's usage. Without the grouping, the field is absent from the rows.